**`ANTHROPIC_ORGANIZATION_ID` and `ANTHROPIC_WORKSPACE_ID` versus provider arguments**

`ANTHROPIC_ORGANIZATION_ID` and `ANTHROPIC_WORKSPACE_ID` are federation environment variables, and they are part of the credential. The Anthropic Terraform provider never treats them as values for its own `organization_id` and `workspace_id` arguments, which come from the provider block alone. Settings with those same names inside a profile file are also credential settings. As an example, `workspace_id` in a profile identifies the workspace to sign in to.